Preparing for QBRs (quarterly business reviews), refining messaging, shaping a product roadmap and spotting bugs are all tasks that can draw on customer data from Intercom. An entry in the Claude marketplace on claude.com names exactly these four as workflows in which teams can use conversations, tickets and user data. The entry is the Intercom connector, and it attributes the access to the Intercom MCP Server.